Stage crews at a touring theater company keep their plugin collection in a private repository, so the developer tests it by uploading a zip. With lighting diagrams included, the file is 45 MB, and the response is `413`.

The `validate_archive` endpoint of the Claude Enterprise Plugins API caps both the `archive` part and the request's declared body length at 32 MB. The remedies are trimming the archive or validating the repository by URL. Since `validate_repository` reads only public GitHub repositories, trimming is the choice here. With the Python SDK:

```python
client = anthropic.Anthropic()

with open("marketplace.zip", "rb") as archive:
    report = client.organization.plugin_marketplaces.validate_archive(archive=archive)
```

Shape mistakes return `400` instead: a body that is not `multipart/form-data`, an `archive` part that is missing, repeated, or not a file part with a file name, or any additional form field.